Sofia runs analytics for a regional newspaper and signs in to her cloud tools with `gcloud`. A bulk article-tagging job that she sent to Claude is done, and she is unsure where her project and workspace belong in the request that removes it.

On Google Cloud (Anthropic managed), both go in the URL path. This command deletes the Message Batch:

```bash
curl https://claude.googleapis.com/v1/projects/$ANTHROPIC_GOOGLE_CLOUD_PROJECT/locations/global/workspaces/$ANTHROPIC_GOOGLE_CLOUD_WORKSPACE_ID/invoke/v1/messages/batches/$MESSAGE_BATCH_ID \
    -X DELETE \
    -H 'anthropic-version: 2026-10-21' \
    -H "Authorization: Bearer $(gcloud auth application-default print-access-token)"
```

The project follows `projects/`, the workspace ID follows `workspaces/`, and the batch ID ends the path after `invoke/v1/messages/batches/`. For authentication, the bearer token comes from her gcloud application-default credentials, printed inline by `gcloud auth application-default print-access-token`. Deletion is possible only for a batch that has finished processing, so an in-progress batch needs to be canceled first.